**Does it matter where a developer launches Claude Code? I'm wondering whether Claude Desktop sessions get a different label than command-line ones in the Compliance API.**

They share one label. Claude Code running on the user's machine, whether in the terminal, in Claude Desktop, or in an IDE extension, is returned by the local session endpoints (`/v1/compliance/apps/sessions/local`) with `product_surface` set to `claude_code`.

How the developer signs in matters more. Capture requires the Compliance API to be enabled for the organization and the user to be signed in with a Claude Enterprise account. Sessions run through Amazon Bedrock, Claude Models on Google Cloud (Google managed), or Microsoft Foundry are not returned, and neither are sessions authenticated with a Claude Console Developer API key.